**`status` and the decision fields on a decided request**

`status` on an entry from the Claude API's List Connector Request Requesters endpoint is `pending` until a member's request for a directory connector is decided, then `approved` or `denied`. A decided entry also carries `resolution_id` (the decision that answered it, prefixed `rsln_`), `resolved_at` (the decision time) and `resolved_by` (the decider).

```json
"resolution_id": "resolution_id",
"resolved_at": "2019-12-27T18:11:19.117Z",
"resolved_by": {
  "email_address": "email_address",
  "name": "name",
  "type": "user_actor",
  "user_id": "user_id"
},
"status": "approved"
```

This beta endpoint needs `anthropic-beta: ce-connectors-2026-09-16` and is restricted to Claude Enterprise organizations without HIPAA readiness enabled.